The `/ip-legal:portfolio` skill in Anthropic's claude-for-legal repository defines six status values for entries in an asset's `next_deadlines` list:

- `upcoming`: more than 90 days out.
- `due_soon`: due within 90 days and not yet filed.
- `overdue`: past the primary due date, within the grace window if there is one.
- `grace`: an explicit flag for being in the grace period, which carries a surcharge.
- `lapsed`: past grace with no action, so the asset is effectively lost unless revivable.
- `filed`: the action was completed this cycle.